`path_prefix` is the optional filter of the `anthropic_beta_memories` data source in the Anthropic Terraform provider. It returns only the memories in a memory store whose path starts with the given prefix; when it is omitted, the whole store is listed. The prefix must end with `/`, and it matches whole path segments. With `/notes/`, the memory at `/notes/todo.md` is returned and the one at `/notes-archive/todo.md` is not.

```hcl
data "anthropic_beta_memories" "notes" {
  memory_store_id = "memstore_..."
  path_prefix     = "/notes/"
}
```